**Polling or webhooks? We offer Enterprise Frontier Safeguards to customers on Claude Platform, and I need to pick one way to track who's approved.**

The two mechanisms do different jobs, so plan on both. The `programs.efs` field on a customer's user profile holds the actual Enterprise Frontier Safeguards (EFS) status, and you read it by retrieving the profile with `GET /v1/user_profiles/{id}`. The `user_profile.program_status_updated` webhook event is only a signal that the status might have changed, and it carries no status itself.

In practice, the event tells you which customer to look at and the field tells you what's true. Some changes, such as a user profile's deletion, send no event at all, so keep a scheduled check alongside the webhook.